Rosa runs a food bank with four paid staff. She writes the grant applications, answers donors, schedules volunteers and assembles the annual impact numbers. She has heard that Claude could take some of this load, but the general AI tips she finds online are written for software companies.

The place for her is the "Claude for nonprofits" collection on Claude Academy, at academy.claude.com/collections/nonprofits. It gathers courses, guides and workflows for two audiences, nonprofit staff and nonprofit admins, and its stated aim is to make a small team go further. Its subjects match Rosa's week: grant research, donor outreach, impact reports and volunteer programs. It also covers setting up Claude for the organization, which matters because Rosa handles that as well. She can open the collection and begin with the three items listed under "Start here".